**Q: The preview pane in Claude Desktop's Code tab used to go completely blank on some sites, and I never knew why. Is it still like that?**

That behavior changed in Claude Desktop v1.21459.0, released 2026-07-14. Since that release, when the Code preview pane can't display a page, it shows a clear message instead of a blank page, and it offers the option to open the site in your browser. The same release added a browser-style address bar to the preview pane. If you remember an empty pane with no explanation, that matches versions before v1.21459.0. On that version, look for the message and use its option to view the site in your browser.